**I audited my agent's `tools` for `ant__` names, found none, and session creation still returns 400. What did I miss?**

Probably the agents that it references. In Claude Managed Agents (beta), a custom tool named `ant__...` causes a new session to be refused with a 400, and that check reaches three places:

- the session's own agent, after any overrides;
- each agent in its roster, the agents a coordinator can delegate to;
- each agent in `workflows.predefined_agents`, the existing agents that a dynamic workflow run may use.

Go through the roster and that list for the prefix. When you find the offending agent, update it with a `tools` value that has no `ant__` name, since that is the only update it accepts. Sessions that already exist aren't stopped by this rule.